A project's files cannot grant Claude Code's sandboxed commands the ability to create user namespaces on Linux and WSL2. If `.claude/settings.json` or `.claude/settings.local.json` sets `sandbox.allowNestedUserNamespaces` to `true`, the value is disregarded. Three places can turn on this sandbox-loosening key (v2.1.305 or later): user settings in `~/.claude/settings.json`, managed settings, and JSON given to `--settings`. Even those three have no effect when the session has `CLAUDE_CODE_SUBPROCESS_ENV_SCRUB` set to `1`. The value `false` has no such limit, and any settings file can supply it under the normal precedence order.